**`503` on a plugin served-version change**

A `503` from `POST /v1/organizations/plugins/{plugin_id}` in the Claude Enterprise Plugins API usually signals a temporary failure, for example a scan result that is unavailable. Like any `5xx` here, it leaves the outcome uncertain, because the served version might have changed. Repeating the request is safe, so retry with backoff and cap the attempts at a limit you choose. Before giving up, fetch the plugin and read `served_version_id`. A `503` that persists calls for choosing another version or contacting support.